**Postmortem: a session that sat waiting after our worker restarted**

*System: a client for Claude Managed Agents using async tools, a beta feature (header `managed-agents-2026-04-01`) in which the agent's scripts keep tool calls open while work continues.*

**What happened.** Our worker process restarted during a report-generation job. It reconnected, found nothing to answer, and left one custom tool call without a result.

**Cause 1: we trusted the idle event.** The worker took its to-do list from the latest idle event. A call can wait on the client while its thread is `running`, so that event might not list it. The calls in the event history have to be read after a reconnect.

**Cause 2: we resumed from a bookmark.** The worker fetched only events after the last one it had read. An event can become readable later than an event that follows it, which means a bookmark can step over a call. The fix lists the session's threads and then lists each thread's events from the start.

**Cause 3: we misread `ask`.** With the history in hand, an engineer saw `evaluated_permission` equal to `ask` and assumed that the call needed approval. We had already allowed it before the restart. An allowed custom tool call keeps showing `ask`, so the right step is to run it and return a custom tool result with no second confirmation.

**Follow-up work.** Nothing in our code limited how long a call could stay unanswered. We now set our own time limit on each call that our code answers and end the call when the limit passes. The agent might call the same tool again after we end a call, so the report tool was also changed to make a repeated call safe.